Constraining with examples and retrieval are both techniques for making Claude more consistent, but they act on different things. Constraining with examples puts a sample of the desired output in the prompt, which shows Claude what its response should look like. Retrieval supplies a fixed information set, such as knowledge base entries, which gives Claude the material its answers rest on. The first concerns form and the second concerns context. Anthropic illustrates the first with a competitor analysis template and the second with an IT support knowledge base.